A developer at a garden-supply business added a new tool to her server, and the hosted assistant cannot use it. She also wonders why drafting a promotion never asks for confirmation. Both follow from the permissions of the Managed Agents merchant agent in the anthropics/commerce-agents repository.

Its MCP toolset is deny-by-default: a tool that the server adds is unusable until it is enabled in the manifest, `agent.yaml`. Among the enabled tools, reads and the `stage_*` tools, such as `stage_promotion`, run without confirmation, because staging records a proposal and changes nothing live. `discard_change` also runs without confirmation. Two tools are `always_ask`, which means the session pauses for an answer before they run: `apply_change` and `save_memory`.